**An old shared tool the admin can't find in settings**

An IT administrator at a logistics company wants to pull an obsolete route planner that a departed dispatcher once made in a Claude chat and shared. He searched Published artifacts in Organization settings > Artifacts and found nothing.

The planner is a legacy Claude artifact, the type made in a chat that shows "Share & copy link" on Team and Enterprise plans instead of "Share." Legacy artifacts aren't listed under Published artifacts. Only the creator can unshare one, and it can't be transferred to another person.

Two routes remain once the creator has left. The organization can add the dispatcher back with the same email address so that she can unshare it herself. On Enterprise plans, the alternative is to permanently delete the chat it was made in through the Compliance API.